Monetization metrics in the metrics-review skill (product-management plugin, Anthropic's knowledge-work-plugins repository) ask whether value is translating to revenue. The list is free-to-paid conversion rate for freemium products, MRR/ARR (monthly or annual recurring revenue), ARPU/ARPA (average revenue per user or account), expansion revenue from existing customers, and net revenue retention, which includes expansion and contraction. Satisfaction metrics ask how users feel about the product: NPS (Net Promoter Score), CSAT (Customer Satisfaction Score), support ticket volume and resolution time, and app store ratings and review sentiment. Both categories are L1 health indicators.